The status value `canceling` appears on the `MessageBatch` returned immediately after a cancel call in the Claude Java SDK. A Message Batch is a group of Messages API requests that run asynchronously, and its processing status is read with `processingStatus()`. Printing that status for the object that `cancel(...)` returns shows the value directly:

```java
MessageBatch canceled = client.messages().batches().cancel(batch.id());
System.out.println(canceled.processingStatus()); // canceling
```

For comparisons, remember that `processingStatus()` returns a class rather than a Java enum, so `equals` is the right test.